# Troubleshooting: Cowork in Claude Desktop can't reach files on a Windows PC

**Symptom.** Cowork tasks fail, or the Cowork workspace does not start, when Cowork runs on a Windows PC.

**Known cause.** A Windows update released September 8, 2026 (including KB5124008) stopped Cowork from reaching files on the PC.

| Affected | Not affected |
|---|---|
| Cowork sessions running on the computer | Cloud sessions, including Chat cloud sessions |
| Cowork on third-party inference deployments | Claude Code, including the Code tab |
| Chat on third-party inference deployments when using advanced file analysis | |

**What does not help.** Restarting or reinstalling Claude has no effect, because the change was in Windows. Updating the app does not repair it either. Claude Desktop v1.52386.0 (2026-09-10) began naming the Windows update as the cause rather than deleting and reinstalling the workspace, but the workspace on those PCs still could not reach files.

**Fix.** The issue was resolved on September 14, 2026, when Microsoft shipped a corrective update. Install the latest Windows update and restart the PC. No Claude Desktop update is needed.

**A separate delay after waking.** On accounts where the automatic move of Cowork scheduled tasks to the cloud has started, a short pause after sleep is expected and is unrelated to the Windows issue. Claude Desktop v1.52386.3 (2026-09-11) changed the move so that the app waits about a minute after the computer wakes and, while offline, checks again every minute. Before that release it tried at once and then waited hours after a failed try.